A Telegram user may have no username at all, or may change it, whereas the numeric ID that Telegram assigns never changes. Granting someone access in the Telegram plugin for Claude Code is done with that permanent number: `/telegram:access allow 412587349` admits the user whose ID is `412587349`, and `/telegram:access remove 412587349` revokes it. Both commands act on the plugin's allowlist, which holds numeric user IDs.